Creating a support ticket, updating it, assigning it, or otherwise managing it and its related records are all actions an AI assistant can take through natural language, provided the required permissions are in place. The integration that offers these actions is the Zoho Desk MCP connector, whose Claude marketplace listing makes them conditional on those permissions.